**Structured Outputs v2**

Structured Outputs v2 is the version of Anthropic's structured outputs feature used by Claude Opus 5.6 and Claude Sonnet 5.6. Anthropic describes it as a breaking change: under v2, the API no longer guarantees that a response matches the developer's schema, the format the developer specifies for the output. Anthropic stated this in a claude.com changelog entry dated Dec 21, 2026.